**We estimate spend by counting tokens in the `thinking` text that Claude returns. The numbers come out far below our output token usage. Why?**

If `display` is `"summarized"`, you're counting the wrong text. The `thinking` field then holds a summary that keeps the key ideas, not the raw thinking. Output tokens on the Claude API count the full thinking, so a short summary can sit on top of much more billed reasoning. For billed tokens, read `usage` in the response.

The summary is a separate product of the request. A different model writes it, and the model that did the thinking never receives it. The complete reasoning travels in the block's `signature`, encrypted.